After a packaging update moved the company's secure shell build to a new folder, a fintech firm's developers on Linux lost all remote connections from Claude Desktop. The operations engineer is puzzled, because the system's own copy is still installed and works from a terminal.

The firm had pinned its build with `sshClientPath` (Claude Desktop 1.46388.1 or later), and that path now points to nothing. If the pinned program is missing, or on macOS and Linux can't be run, SSH connections fail. Claude Desktop never runs another `ssh` program in its place, even a working one. She needs to update `sshClientPath` to the new absolute path everywhere settings are managed, or restore the program. Windows has one exception: if the pinned program exists but can't be started, the app's built-in SSH client can still make the connection.